**Is single sign-on required for a given email domain?**

The requirement is reported per domain and separately for two products. For Claude.ai sign-in with an email address on the domain, the boolean is `sso_claude_ai_enforced`. For Claude Console sign-in, it is `sso_console_enforced`. Both appear next to `domain` and `idp_connection_ids` in every entry of the `verified_domains` setting, which the Compliance API includes in its effective organization settings response (GET `/v1/compliance/organizations/{organization_id}/settings`). Reading them requires an API key that is not restricted to one organization, since the setting describes the parent organization's verified domains.